**What belongs in a call's first running result**

The first running result is the `tool_result` with `status: "running"` that makes a call async on the Claude Messages API. It should be short, say that the work is still running, and omit text from sources outside the application's control.

```json
{ "type": "tool_result", "tool_use_id": "toolu_01", "status": "running", "content": "The crawl is still running. Job ID job_42." }
```

Content that reads like a final outcome can lead a model such as `claude-opus-5-6` to treat the call as finished, so output goes in late results.